**Q: Our TypeScript service has long run with `ANTHROPIC_PROFILE` naming a profile we deleted. Nothing complained on the pre-1.0 Anthropic TypeScript SDK. Will that survive an upgrade?**

No. `ANTHROPIC_PROFILE` names a saved credential profile, such as one created by `ant auth login`. The TypeScript SDK before 1.0 skips a profile that doesn't exist, which is why you saw no complaint, and the PHP SDK before 1.0 does the same. In current Anthropic SDKs for the Claude API, a nonexistent profile is an error, and the SDK does not fall through to other credentials.

Before upgrading, remove the variable or point it at a profile that exists. The `ant` CLI shows the saved names:

```sh
ant profile list
```